A GIS specialist at a planning department can no longer add a plugin that she wrote to Claude Desktop, yet the ones that she installed in the summer still work. Her machine runs a version above 1.37937.0.

Claude for Government release 2026.09.10.1 explains both halves. It added two settings under Config > Integrations, "Let members add plugin marketplaces" and "Let members add their own plugins", both off by default. Members on Claude Desktop 1.37937.0 or later could no longer add plugin marketplaces or their own plugins unless an admin turned these on, while marketplaces and plugins already added kept working.

She needs an admin to turn on "Let members add their own plugins". Both settings exist at the tenant, organization, and group levels, so the admin can set this one for her group.